The Whiteboard Project table in the Zoom plugin's granular OAuth scopes reference (granular-scopes.md, in Anthropic's knowledge-work-plugins repository) gives these scopes for the basic Zoom Whiteboard project endpoints:

| Endpoint | Scope |
|---|---|
| Create a new project | `whiteboard:write:project` |
| Get a project | `whiteboard:read:project` |
| Update project basic information | `whiteboard:update:project` |
| Delete a project | `whiteboard:delete:project` |
| List all projects | `whiteboard:read:list_projects` |

Every one of the five is also listed with an `:admin` suffix, for example `whiteboard:delete:project:admin`.